If all twelve sample receipts come back with the same decision, whether all `approve`, all `reject` or all `escalated`, the run is not a healthy one. The receipts were designed to hit every branch of the sample expense policy, and a healthy run yields a mix of the three decision kinds. This standard comes from the README of the Gate expense-approver example, part of the Claude Managed Agents cookbooks in Anthropic's claude-cookbooks GitHub repository.